`baseUrl("https://api.anthropic.com")` is the kind of builder call that a hand-made `HttpRequest` needs in the Claude API Java SDK release for API version `2026-10-21`. The requirement applies whenever your own code constructs the request, for example in a test of an interceptor. Leave the base URL out and `build()` throws an `IllegalStateException`.

```java
HttpRequest request = HttpRequest.builder()
    .method(HttpMethod.GET)
    .baseUrl("https://api.anthropic.com")
    .build();
```